**Q: I believe the audit report from the Design plugin's accessibility-review skill has dedicated tables for contrast, keyboard and screen reader results, on top of the WCAG findings. Correct?**

Correct. The template in Anthropic's accessibility-review skill adds three tables. The color contrast table records each element's foreground, background, ratio, required ratio and whether it passes. The keyboard navigation table records tab order and the behavior of Enter/Space, Escape and the arrow keys:

```markdown
### Keyboard Navigation
| Element | Tab Order | Enter/Space | Escape | Arrow Keys |
|---|---|---|---|---|
| [Element] | [Order] | [Behavior] | [Behavior] | [Behavior] |
```

The screen reader table shows how each element is announced and any issue with it. The report closes with "Priority Fixes", a ranked list that runs from a critical fix through a major one to a minor one.